A community theatre rehearses over video in a custom web page, and Hana, the volunteer who maintains it, wants a red dot on screen only while the rehearsal is actually being captured to the cloud. The Zoom Video SDK for Web reports cloud recording state changes through the `recording-change` event. The current state is in `payload.state`, with values such as 'Recording', 'Paused' and 'Stopped'. The event-handling example in the Zoom plugin for Claude tests for one value only:

```javascript
client.on('recording-change', (payload) => {
  const { state } = payload;
  // state: 'Recording', 'Paused', 'Stopped', etc.
  
  if (state === 'Recording') {
    showRecordingIndicator();
  } else {
    hideRecordingIndicator();
  }
});
```

The indicator is shown when the state is 'Recording' and hidden for every other state, so Hana's dot disappears during a pause as well as after a stop.